**Troubleshooting: a subagent's tool call failed and no prompt ever appeared**

*Applies to:* multiagent sessions in Claude Managed Agents (beta) that use the `auto` permission policy.

*What you see.* A subagent reports that it couldn't run a tool. Your client watches the primary thread, the session-level event stream, and it received neither a permission request nor an error for that call.

*Why it happens.* The primary thread receives a cross-posted event, tagged with the originating `session_thread_id`, when a subagent needs something from your client, such as permission for a tool call or a custom tool's result. Permission is needed under `always_ask`, and under `auto` only when the server reaches no determination. A denial under `auto` is different: the server has decided, and nothing is cross-posted. The event and the error tool result exist only on the subagent's own thread stream, and the subagent continues running.

*How to confirm it.* Read the subagent's history. With the Python SDK:

```python
for event in client.beta.sessions.threads.events.list(
    thread.id,
    session_id=session.id,
):
    print(f"[{event.type}] {event.processed_at}")
```

*A fix that won't work.* Under `auto`, your `user.message` events can lead the server to allow a call that it would otherwise deny, so it is tempting to have the primary thread's agent tell the subagent that the user approved the action. The server doesn't count that as your intent. Messages that the primary thread's agent sends to a subagent don't qualify, and your client posts no messages in a subagent's thread, so nothing in that thread speaks for you.